A support engineer notices queued agent work sitting in a half-finished state hours after a halt was put in place, and it shows no sign of clearing. This is expected in the openshell-policy reference of `anthropics/claude-quickstarts`.

While an `agentpolicy stop` stands, each covered session that the Claude Managed Agents API hands out is refused, and its work item is left `stopping`. Nothing releases that on its own. `agentpolicy resume` force-stops those items and sends each such session `user.interrupt`, which closes the tool call it was refused on, so its next message runs.

These API calls need the operator's own credentials, from `ant auth login` or `ANTHROPIC_API_KEY`. That holds for `stop`, `resume` and the reviewer, the service that decides proposed network rules. Without credentials they do the rest of their work and say what they could not do.